**Is HIPAA status decided per feature inside Managed Agents? Wondering whether scheduled deployments are treated separately from ordinary sessions.**

They aren't treated separately. Claude Managed Agents is not eligible for HIPAA, and that status applies to all Managed Agents sub-features. Scheduled deployments, the beta feature that starts agent sessions on a cron schedule, are one of those sub-features, so they are not HIPAA-eligible either. Starting a session from a schedule instead of by hand makes no difference. The applicable endpoints for Managed Agents data handling are `/v1/agents`, `/v1/sessions` and `/v1/environments`.